A survey-analysis product runs Claude through Amazon Bedrock for dozens of research agencies. Its support lead wants a chart that answers two recurring questions for any agency: where its retained data ends up, and who handles the reviews.

If the vendor is an Enterprise Frontier Safeguards (EFS) platform, meaning a company that offers EFS to its own end customers, the chart needs three rows:

| Agency | Data stored in | Safety Cases reviewed by |
| --- | --- | --- |
| Eligible, vendor holds the S3 bucket and KMS key | Vendor's bucket | Vendor |
| Eligible, agency holds the S3 bucket and KMS key | Agency's bucket | Agency |
| Not eligible | Amazon's storage | Amazon |

Eligibility is the first question to settle. The choice of bucket and key holder exists only for eligible end customers. For an agency that isn't eligible, Amazon covers both storage and review.